**Raw Video Capture guide (zoom-meeting-sdk-windows)**

Raw Video Capture, at `examples/raw-video-capture.md`, is the first guide that the zoom-meeting-sdk-windows skill lists for capturing video or audio with the Zoom Windows Meeting SDK. It covers the Recording vs Streaming approaches, the permission requirements (host, OAuth tokens) and audio PCM capture. The skill describes it as a complete video workflow and ships within the partner-built Zoom plugin in Anthropic's knowledge-work-plugins repository.